In a tabletop role-playing app, a Claude API game master runs campaigns that last hundreds of turns. The developer built a dashboard that adds up the top-level token counts from each response and labels the sum "cost per campaign". He trusts it for short sessions and wonders whether it holds for long ones, where requests run compaction.

For those requests it is incomplete as a method. Compaction is a server-side step, and a Claude API request that runs such a step itemizes the step's tokens under `usage.iterations`. Reading only the top-level `usage` counts is the pitfall. The dashboard should check whether a response carries `usage.iterations` and, when it does, sum the iterations to get that request's token figures. The same handling applies to any other server-side step itemized there.